**`CLAUDE_CODE_ENABLE_FINE_GRAINED_TOOL_STREAMING`**

`CLAUDE_CODE_ENABLE_FINE_GRAINED_TOOL_STREAMING=1` turns on fine-grained tool streaming in Claude Code when requests go through a custom base URL, such as an LLM gateway set with `ANTHROPIC_BASE_URL`. The feature belongs to the defaults Claude Code reserves for direct connections to Anthropic, so routing through a custom base URL leaves it off unless a developer sets this variable.

```bash
export CLAUDE_CODE_ENABLE_FINE_GRAINED_TOOL_STREAMING=1
```